**Three kinds of excess input and how to remove each**

Input that slows the first token of a Claude API call tends to take three forms. Some prompt text is never used by the task, and it can be deleted. Tool definitions and instructions that are only sometimes needed can stay outside the context until the model loads them. Long documents or tables of which the task needs a small part can sit behind a tool that returns just that part. These remedies are called trimming, deferring and making access efficient.